**`send_to_parent` in the Claude Cookbook's Managed Agents multiagent notebook**

`send_to_parent` is how subagents return results to their coordinator in the Claude Cookbook notebook "Multiagent: watch a curriculum team work in real time", published July 15, 2026, for the Claude Managed Agents beta. Each subagent's system prompt names `send_to_parent` and specifies the JSON shape of the report. The standards researcher's prompt ends with this instruction:

```
Return via send_to_parent:
{"standards": [...], "prior_knowledge": ..., "leads_to": ...,
"misconceptions": [...], "sources": [...]}
```